Linked billing works with nine models from the Fable, Mythos and Haiku families, alongside its supported Opus and Sonnet models. The feature, in beta on the Claude API under Claude Platform OAuth, lets an app bill requests to a customer's linked organization.

- Fable: `claude-fable-5-2`, `claude-fable-5-1`, `claude-fable-5`
- Mythos: `claude-mythos-5-2`, `claude-mythos-5-1`, `claude-mythos-5`, `claude-mythos-preview`
- Haiku: `claude-haiku-5-5`, `claude-haiku-4-5-20251001`